**Showing "name (size)" next to a download button**

*Our UI lists documents that Claude made with Agent Skills. All I have is a string like `file_011CNha8iCJcU1wXNR6q4V8w`. I was going to download each file just to measure it, which feels wasteful. Is there a lookup?*

That string is a Files API file ID, and a metadata call gives you both values. In the Anthropic Python SDK, `client.files.retrieve_metadata(file_id=file_id)` returns an object with `filename` and `size_bytes`, the file's size counted in bytes:

```python
client = anthropic.Anthropic()
file_id = "file_011CNha8iCJcU1wXNR6q4V8w"

file_info = client.files.retrieve_metadata(file_id=file_id)
print(f"Filename: {file_info.filename}, Size: {file_info.size_bytes} bytes")
```

Fetching the content is a different call, `client.files.download(file_id=file_id)`, which you can make when the user clicks the button.